When a session started by a cron schedule still runs under its old spending cap after the deployment was edited, nothing has failed. In the Claude Managed Agents beta, a running session holds on to the cap it received at creation, and the way to change it is a session update on that particular session. Editing the scheduled deployment's `budget` reaches only future work, beginning with the next session that the deployment fires.